**What `claude auto-mode defaults` leaves out**

`claude auto-mode defaults` is the Claude Code command for reading the wording of rules built into auto mode, the mode in which a classifier reviews tool calls in place of routine permission prompts. Passing a built-in rule's name, without brackets, to `claude auto-mode defaults --label` shows the rule's full text. Policy names such as `[Destructive or Unwanted Actions]` are different. They come from the server-side classifier, each one is only a category, and the command doesn't list their wording.